When a developer wants an MCP server to put something interactive in front of a Claude user, such as a map to explore or a chart to work with inside the conversation, the feature to build is an MCP App. The server renders that UI within the Claude conversation. The tool for building it is the MCP Apps SDK, used as part of the developer's own MCP server.